**Q: If I have a document open inside Claude and ask it to edit something, do I get a say in what it does? And do I have to stop working while it edits?**

You get a say, and you can keep working. With the expanded interactive connectors that Anthropic announced on November 10, 2026, you can ask Claude to change a page, row or file that you have open in a supported tool. You approve its actions the same way you approve a connector's actions, so the approval step is a familiar one if you already use connectors. Changes appear in the tool as Claude makes them, which lets you continue working right alongside it.